**Q: Which Zoom webhook tells me a meeting's RTMS stream is ready, and what's in it?**

The event is `meeting.rtms_started`, which Zoom sends when the RTMS stream is ready for a meeting. As documented in the Zoom plugin in Anthropic's knowledge-work-plugins repository, its payload carries `account_id` and a nested `object` with six fields: `meeting_id`, `meeting_uuid`, `host_id`, `rtms_stream_id`, `server_urls` and `signature`. The `server_urls` value is a `wss://` address for the WebSocket signaling server.

```json
{
  "event": "meeting.rtms_started",
  "payload": {
    "account_id": "account_id",
    "object": {
      "meeting_id": "meeting_id",
      "meeting_uuid": "meeting_uuid",
      "host_id": "host_user_id",
      "rtms_stream_id": "stream_id",
      "server_urls": "wss://rtms-sjc1.zoom.us/...",
      "signature": "auth_signature"
    }
  }
}
```